**Q: If I put proposed UI copy into an html-plan `doc-draft` block and the reader rewrites it, I get their change back as a diff. Have I got that right?**

That's right. In the html-plan plugin (anthropics/claude-plugins-community on GitHub), `doc-draft` holds long text that the reader should edit, and the edit comes back as a diff. It takes `id` and `label` attributes, and the text sits in a plain-text script as the first child:

```html
<doc-draft id="copy" label="The failure notice">
<script type="text/plain">
We tried 3 times. It is in Scheduled.
</script>
</doc-draft>
```

The skill's blocks reference groups `doc-draft` with `doc-flow` and `doc-tree` as blocks to reach for only when no main block fits.